**Wanted: more tools later, same cached prefix**

A developer wants Claude to pick up additional tools only when a task calls for them, and also wants prompt caching to keep working. Editing tool definitions between Claude API requests defeats the second goal, since that invalidates the entire cache. What satisfies both goals is a mechanism that delivers newly found tools inside the conversation history, as `tool_reference` blocks, and leaves the prefix alone. The tool search tool provides that mechanism.